# Decision guide: writing to `$.store` when several Claude Code sessions run your mod

A Claude Code mod is a plugin that can draw panes and buttons, and `$.store` is where it saves values between sessions. Before adding a `$.store.set` call, decide which situation the value is in.

**Do the sessions change different items?** Give every item a key of its own. A `set` alters nothing but the key passed to it, so a session writing one key and a session writing another do not overwrite each other.

**Do several sessions change the same value?** A shared counter is the typical case, since each session writes the same key. Fetch the key with `$.store.get` in the callback, right before the write, and compute from that result:

```javascript
const saved = Number((await $.store.get('count')) ?? 0)
await $.store.set('count', saved + 1)
```

A button whose `onPress` handler works this way picks up what other local sessions have done. If a second session pressed its button three times after this session began, the next press here saves a count with those three included, and it shows that count once the handler also writes the new number to `$.state`, the reactive state the pane draws from.

**Does either choice make the write atomic?** No. Separate keys and a last-moment read are the two ways to make a lost write less likely. With the last-moment read, another session's write to the same key is still replaced when it falls between your `get` and your `set`.